Billing through Google Cloud Marketplace, access governed by Google Cloud IAM, and an API that Anthropic itself operates came together in one offering on October 22, 2026. A customer's Google Cloud project was the way in to the Claude API, and Claude Opus 5.5 could run with fast mode there from the first day. Anthropic launched this offering as Claude Models on Google Cloud (Anthropic managed).